The `k12-lesson-plan-creation` skill in Anthropic's anthropics/k12-teacher-skills repository gives the science exit ticket, the last phase of a lesson, a different form for each grade band:

- **Grades K–2:** a drawing or an oral prompt.
- **Grades 3–5:** a new small phenomenon, not the one investigated in class, which students explain using what they figured out that day.
- **Grades 6–12:** a return to the opening quick-write, where students self-assess what evidence changed their thinking.